**Linux-side execution on a Windows PC**

Windows users who want Claude Code, tools, and git to run on the Linux side with native paths can place the whole session in a WSL 2 distribution. The Claude desktop app supports this from its Code tab: click the environment selector below the prompt box and choose the **WSL** entry in place of Local, Cloud, or SSH.